**Q: Isn't "AI Fluency for pK-12 Train the Trainer" just a renamed version of "AI Fluency for pK–12 Educators"?**

No, they are separate courses, although one grew out of the other. AI Fluency for pK-12 Train the Trainer, offered on Claude Academy, builds on AI Fluency for pK–12 Educators and adapts that work into a train-the-trainer format. The Train the Trainer course is meant for educators who will facilitate AI fluency learning for other educators. AI Fluency for pK–12 Educators is where you build your own fluency, and the trainer course is where you prepare to lead colleagues through a workshop.